**Getting `Fast mode needs Vertex region` when I type `/fast` in Claude Code. What does it want?**

Your model is running in a region where fast mode isn't offered. On Google Cloud's Agent Platform, fast mode, the quicker and more expensive configuration toggled by `/fast`, works only when Opus 5.6 or Fable 5.2 runs in one of three locations: the global region, the US multi-region, or the EU multi-region.

Anywhere else, `/fast` displays a message containing `Fast mode needs Vertex region`, and non-interactive sessions run at standard speed. To fix it, set a supported region in your shell before launching Claude Code:

```bash
export VERTEX_REGION_CLAUDE_5_6_OPUS=global
export VERTEX_REGION_CLAUDE_FABLE_5_2=global
```